An agent that gets instructions in Japanese one day and Brazilian Portuguese the next needs no language feature switched on first when it runs on Claude Managed Agents. Working across languages is active there at all times and for every Claude model. This capability goes by the name multilingual support, and its status in Managed Agents is "always on," the same status it has in the Messages API.